Planning to have a worker in your self-hosted sandbox execute tools you wrote for a Claude Managed Agents agent? Expect beta status whichever supported platform you choose, whether that is Claude Platform on AWS or the Claude API. The feature, known as custom tools in self-hosted sandboxes, sits under the beta header `managed-agents-2026-04-01`.